**Where a PDF's bytes go in a message to Claude on Amazon Bedrock**

After a PDF has been read as binary data in Python, its bytes need a place in the message sent to Claude on Amazon Bedrock. They are stored under a `"bytes"` key, and that small dictionary becomes the value of `"source"`, a required field in the `"document"` object. This snippet follows the data from the file on disk to that field:

```python
with open("./earth.pdf", "rb") as f:
    file_bytes = f.read()

block = {"document": {"format": "pdf", "name": "earth", "source": {"bytes": file_bytes}}}
```